Some listings on a used-electronics shop read "Lightly used 27" and then nothing more, although Claude was asked for a full paragraph about a 27" monitor. The logs show no errors.

The shop's `save_listing` tool has `eager_input_streaming: true`, the Claude API setting that streams tool input in fragments without server-side validation. The Python and TypeScript SDKs accumulate those `partial_json` fragments with a tolerant partial-JSON parser. An unescaped quote inside a string, such as the inch mark, ends the string early, and trailing garbage is dropped. Malformed input therefore often comes back as a silently truncated object instead of an exception.

A `try` block alone will not catch this. The shop should validate the parsed input against the tool's schema before saving, run the tool only when `stop_reason == "tool_use"`, and still guard the exception the SDKs raise for JSON that they cannot parse at all.